**Is there a catalog of everything Claude Platform can do?**

*Just getting started here! I keep stumbling on features by accident, and I never know whether I can use them where I'm deploying. A single list would help a lot.*

The Features Overview page is that list:

```
https://platform.claude.com/docs/en/build-with-claude/overview.md
```

For the features of Claude Platform, it tells you what each one is for and where each one is available. The purpose descriptions help you match a need to a feature, and the availability information answers your deployment question before you write code around something. You can read the page as Markdown with `curl` or a web fetch tool, since its URL ends in `.md`.